**Q: At our firm I'm usually the last person to touch a batch of PDFs before they go out the door. Does the Omitly plugin for Claude have anything aimed at that moment, right before sending?**

It does. Omitly, a plugin of on-device PDF tools in the Claude marketplace, includes omitly-pre-send, which its listing describes as the "Last step before a PDF leaves the firm".

The listing says omitly-pre-send is meant for when the user is about to send, serve, produce, file, share or send for signature one or more PDFs. That wording covers a batch as well as a single document, and the PDFs can be local or attached. One example that the listing gives is a data-subject access response.